# How each attestation value appears in Security posture results

A stored attestation activity from the Claude Compliance API's Activity Feed carries a value of `completed`, `accepted_risk`, or `control_failed`. That value decides what the Security posture endpoint should show beside an `attested`, `changed`, or `renewed` activity.

**Completed.** While in effect, `completed` pairs with the response status `attested_completed`. Equal `created_at` and `attested_at`, a `state` of `in_force` (a `null` `state` reads the same way), and a paired status give Match. A `null` attestation is Expected when `status` is neither `not_attested` nor `failed` with a `null` `current_value`. One case is excluded: an activity created after the first run that meets `failed` with a `current_value` on its first comparison is flagged.

**Accepted risk.** Both `attested_accepted_risk` and `failed_check_accepted_risk` pair with `accepted_risk`. A `null` attestation with `passed`, `matches_profile`, or `exceeds_baseline` is Expected, and the job stores a placeholder, a stand-in for what one source lacks.

**Failed.** Nothing pairs with `control_failed`. A `null` attestation is Expected with `failed`, with any status the automatic check gives, or with `not_attested` from the end date (`review_date`, in UTC) on. Act once when `status` leaves `failed` from that date on.

A `null` attestation that fits no other case was most likely cleared: store a placeholder and flag it for review once.

**Ended attestations.** A `lapsed` activity matches a `null` attestation. With `accepted_risk`, it also matches the earlier activity's time with `state` `check_passing` or `setting_changed`. A `cleared` activity, or no activity, matches `null` too, unless `status` is `failed` with a `null` `current_value`.